A difficult question does not have to be typed out, because spoken conversations in the Claude apps can run on the models that text chat uses. Which of those models a person can pick depends on their plan, and Claude Fable is currently left out of the spoken option. The feature that works under these terms is voice mode, in beta for Free, Pro, Max, Team, and Enterprise users.